**Signed in to the `ant` CLI as an admin so I can disable a telemetry destination. My shell also exports `ANTHROPIC_API_KEY`. Does that matter?**

It does: leave `ANTHROPIC_API_KEY` unset whenever you use a sign-in or a token for this.

```bash
unset ANTHROPIC_API_KEY
```

The background is a change from December 9, 2026. From that date, API keys from the Claude Console, including Admin API keys, could only view and test telemetry destinations. Adding, changing, disabling, or deleting a destination requires one of three routes:

- the Claude Console
- a sign-in to the `ant` CLI as an admin
- a service account's `org:admin` token

Your admin sign-in is one of the valid routes, so unset the variable and then disable the destination.